**Cleaning up after a Managed Agents experiment**

Once you are finished with a Claude Managed Agents session and no longer need its agent or environment, retire all three. Decide first whether you want the agent and environment again, because the step cannot be undone; if so, leave them alone. In the Python SDK the operation is `archive`, found under `client.beta` on `sessions`, `agents`, and `environments`. Pass each object's `id` along with `betas`, where `BETAS` is a variable you define.

```python
client.beta.sessions.archive(session.id, betas=BETAS)
client.beta.agents.archive(agent.id, betas=BETAS)
client.beta.environments.archive(environment.id, betas=BETAS)
```